An operations manager at a publisher with three imprints notices that Claude asks which brand to use when staff request a deck. A friend at another company says Claude never asks her.

The difference is whether the organization has a default design system. A design system is a company's design decisions written down for reuse, and the feature is in beta on Claude's Pro, Max, Ultra, Team and Enterprise plans. With a default in place, Claude uses it without asking. When an organization has design systems but no default, Claude asks which one to use. To stop the question, the manager asks an owner of the organization to set a default.

Once a design system is in use, Claude reads its overview first for each request, then only the parts that the task needs.